Lena's export job saves its position halfway through a long list of per-user Claude costs and resumes the next morning. Today the resumed request fails with HTTP 410, and her retry loop keeps resending it.

The job pages through the legacy `GET /v1/organizations/analytics/user_cost_report` endpoint (Get Per-User Cost), which requires a Claude Enterprise plan and an API key with the `read:analytics` scope. The saved position is the `next_page` cursor, an opaque value sent back as the `page` parameter. A cursor can expire after the underlying data refreshes, which typically happens every 4 hours. The request then returns HTTP 410, and pagination must restart from the first page.

Lena should handle 410 separately from other errors: drop the stale cursor, send the request again without `page`, and replace the partial results. Fetching all pages in one run lowers the chance of crossing a refresh. New integrations should use `GET /v1/organizations/analytics/cost`.